**Which key to press while Claude is working in Claude Code**

Every action below belongs to Claude Code's `Chat` keybinding context, the main chat input area, and the keys are the defaults.

*You are still writing.* Ctrl+J (`chat:newline`) adds a line without submitting, and Ctrl+_ or Ctrl+Shift+- (`chat:undo`) reverses the last action. For a long draft, Ctrl+G or Ctrl+X Ctrl+E (`chat:externalEditor`) opens an external editor, and agent view's dispatch input follows that action's single-keystroke bindings too. Ctrl+S (`chat:stash`) stashes the prompt, and Escape (`chat:cancel`) cancels the input.

*The message is ready and timing is not a concern.* Enter runs `chat:submit`.

*The message must not interrupt the current turn.* Press Ctrl+X Enter for `chat:queueSubmit`, which needs v2.1.247 or later. It marks the message to wait its turn, so Claude Code queues it while Claude works and never interrupts. It also differs from `chat:submit` in submitting the draft even while an autocomplete suggestion is highlighted.

*Queued messages should go out now.* `chat:sendNow`, available in v2.1.275 or later, sends the queue and your draft with it right away. With nothing running it submits the draft, and in shell mode it only queues the command. It has two keys, Ctrl+Enter and Ctrl+X Ctrl+S. Choose the second if your terminal does not report extended keys, because such terminals deliver Ctrl+Enter as plain Enter.

*Background subagents need to stop.* Press Ctrl+X Ctrl+K (`chat:killAgents`) twice within 3 seconds. It stops all running background subagents in the session and turns off artifact auto-replies for the rest of it. The shortcut works while a background subagent's permission prompt is open.